**Comparison: figures and their qualifiers in the pulse day record**

The pulse day record, a handoff contract in the claude-for-manufacturing plugin (anthropics/claude-plugins-official), stores one site's results for one production day. Each group of figures travels with fields that qualify it, and the groups differ in when the figure is null and what the qualifier discloses.

| Group | Figures | When null | Qualifying fields |
|---|---|---|---|
| Output against plan | `planned_qty`, `actual_qty` (good output) | The planning or production export, respectively, is missing | `output_provisional` |
| Downtime | `downtime_by_reason`, `downtime_minutes_total` | The downtime export is missing | `uncoded_share` |
| Losses | `loss_usd`: `{scrap, downtime, currency}` | `downtime` when unpriced; `scrap` when no standard cost was available | `rate_source`, `unpriced` |

The output quantities map each unit to a number and are never summed across units. Their flag, `output_provisional`, is required and is true when any match behind the totals rests on a normalization nobody has approved.

Downtime figures include ranked records only, and each reason entry carries `reason_code`, `minutes` and `events`. The companion object `uncoded_share`, shaped `{events, minutes, of_events, of_minutes}`, captures downtime coded `Other` or blank.

For losses, the `loss_usd` object itself is required even when a value inside it is null. `unpriced` lists every quantity left unpriced and why, for example "PN-4402-A scrap, unit conflict each / box12". `rate_source` takes one of `env_variable`, `profile_confirmed`, `profile_placeholder` or `unset` and never contains the rate value itself.

The site's OEE figure is qualified by two required text fields. `quality_convention` repeats the definition the report stated, either "good ÷ (good + scrap)" or first-pass yield. `oee_basis` describes the roll-up method for the site figure and names the excluded assets along with the reason for excluding them.